**Has anyone used memory in Claude Managed Agents for document checking? I'd like a real example with numbers.**

Wisedocs is one. It built its document verification pipeline on Claude Managed Agents and used cross-session memory, meaning memory that carries over from one session to the next, so its agents could spot and remember recurring document issues. In Wisedocs' words, the memory let its agents "identify and remember common issues — including ones we didn't think about." The company reported that this sped up verification by 30%. Wisedocs also said a good memory API gets rid of many infrastructure headaches, especially when building across agents and sessions.